tl;dv emerged in the wake of the 2020 remote work boom as an answer to the growing need for efficient management of virtual meetings. Its initial product offered automated recording, transcription and summarization of video meetings. According to the Claude case study on the company, tl;dv then faced challenges in delivering fast, accurate and actionable insights to its users, and it turned to Claude to power its next generation of meeting intelligence.